A thinking allowance that stays the same no matter how hard the task is applies to Claude Managed Agents agents on Claude 4.5 models. Whether the agent faces a short lookup or a long multi-step job, the token budget for its thinking is set by the platform and can't be changed by the developer. Thinking against a token budget like this is called extended thinking. Agents on other models don't use it, because Managed Agents gives them adaptive thinking.